**Q: I've heard there's a Zoom add-on for Claude. Is it only for calling Zoom's REST API?**

No, it covers more than that. The Zoom Plugin, listed in the Claude plugin marketplace at claude.com/marketplace/plugins/zoom-plugin, describes itself as a "Claude plugin for planning, building, and debugging Zoom integrations across REST APIs, SDKs, webhooks, bots, and MCP workflows." REST APIs are one of five areas in that description. The other four are SDKs (software development kits), webhooks, bots, and MCP (Model Context Protocol) workflows. The listing also names three kinds of work on a Zoom integration: planning it, building it, and debugging it. A developer designing a Zoom bot or tracking down a fault in a Zoom webhook is therefore within the Zoom Plugin's stated scope.